An idle Claude Managed Agents session is not always finished; it may be waiting for the client to act. A PHP event loop that exits on every `session.status_idle` event would stop reading while the session still expects an answer. To tell the cases apart, inspect `$event->stopReason->type` in the SDK's beta stream and leave only when it differs from `requires_action`.

```php
foreach ($stream as $event) {
    if ($event->type === 'session.status_idle' && $event->stopReason->type !== 'requires_action') {
        break;
    }
}
```